Because a team's red lines (AI use cases that are an automatic no) drive the triage skill, they have to be recorded correctly during setup of the ai-governance-legal plugin from anthropics/claude-for-legal. For that reason the closing summary singles out the use case registry as the part users should check hardest and asks them to confirm that their red lines were captured correctly. This step is written into the plugin's cold-start-interview skill.